**Q: I've set up a few connectors before and like to know the tool surface up front. Which tools does Aurora expose for Consilio?**

Aurora, the read-only connector in the Claude marketplace that gives Claude access to Consilio data, provides four tools:

- `searchMatters`
- `searchWorkspaces`
- `searchDocuments`
- `searchTickets`

All four names begin with `search`, which is consistent with the connector being read-only. Three of them name the objects that Aurora's marketplace listing describes working with: matters, which a user can ask Claude to find by client or alpha-code; workspaces, which Claude can list inside a matter; and documents, which Claude can search by full text. The fourth tool, `searchTickets`, names tickets.